**Code execution and the strict server tool rule**

Code execution is the exception to a rule that covers strict server tools on Claude Platform. The rule comes from strict tool use, the mode set with `strict: true` so that tool inputs follow a JSON Schema. It says that a strict server tool runs only when the call made to it matches its schema. Developers should therefore not assume that the match requirement holds for code execution as it does for other strict server tools.